The component real-city-map-design-for-minecraft belongs to Real City Map Design for Minecraft, Pagespool's plugin on the Claude marketplace. Its description names two situations for using it. In one, someone wants a real town, city, neighborhood, street or landmark in Minecraft. In the other, someone asks how to get a real map, Google Maps or OpenStreetMap into the game. A person's hometown, to walk through, is given as an example.